**Q: My response handler has a switch on why generation ended, written back in the Claude Opus 4.1 days. Which cases is it missing for Claude Fable 5.2?**

Add two. An application moving from Claude Opus 4.1 or earlier to Claude Fable 5.2 needs to handle the `refusal` and `model_context_window_exceeded` stop reasons, which are values the Messages API uses to report why a response stopped. Give each one its own branch instead of letting it fall into a default case. The same migration calls for a review of your prompts: check them against Anthropic's prompting best practices before you run them on `claude-fable-5-2`.